After a reorganization, the IT lead at a large agency has to rework which client workspaces are tied to a Claude API tracing export. Some weeks one workspace changes, and this week dozens do. He also wonders how far the setup can grow.

The export is a telemetry destination, an OpenTelemetry destination in the Claude API's beta Telemetry Destinations endpoints. An `include` or `exclude` destination has a workspace list, which holds at most 1,000 workspaces and can be changed in two ways.

For small edits, he adds or removes one workspace at a time:

```
POST   /v1/organizations/telemetry_destinations/{destination_id}/workspaces/{workspace_id}
DELETE /v1/organizations/telemetry_destinations/{destination_id}/workspaces/{workspace_id}
```

For this week's larger change, he replaces the whole list with an update:

```
POST /v1/organizations/telemetry_destinations/{destination_id}
```

Whichever method he uses, the list must stay within the limit of 1,000 workspaces.